A junior associate has a log of withheld documents to check before production, and one email could be read as either legal advice or business advice. She wants the tool to settle it so she can move on.

The `/privilege-log-review` skill in the litigation-legal plugin of Anthropic's claude-for-legal GitHub repository will not settle it. The skill tells Claude not to make close privilege calls. Instead the entry gets a ⚠️ flag, and in the skill's words ⚠️ means "a human decides." The skill's purpose is to sort the obviously privileged and obviously unprivileged entries so that attorney time goes to the ones that need thought. For her email, the flag records the specific open question and the evidence cutting each way, and an attorney makes the decision.